# Worked example: one resume function for three backends

Suppose a team using the Claude Agent SDK for TypeScript wants to try each reference `SessionStore` adapter before settling on one. The adapters are copied from the SDK's examples, since they are not on npm and are not maintained as production code. Construction differs by backend, while resuming does not.

For S3, supply the `bucket`, a `prefix` and an `S3Client` from `@aws-sdk/client-s3`:

```typescript
import { S3Client } from '@aws-sdk/client-s3'
import { S3SessionStore } from './S3SessionStore.js'

const store = new S3SessionStore({
  bucket: 'my-claude-sessions',
  prefix: 'transcripts',
  client: new S3Client({ region: 'us-east-1' }),
})
```

Redis needs an `ioredis` client and a `prefix`:

```typescript
import Redis from 'ioredis'
import { RedisSessionStore } from './RedisSessionStore.js'

const store = new RedisSessionStore({
  client: new Redis({ host: 'localhost', port: 6379 }),
  prefix: 'transcripts',
})
```

Postgres takes a `pg` pool and adds one step. Awaiting `ensureSchema()` before the first `query()` runs `CREATE TABLE IF NOT EXISTS`, and because the call is idempotent, repeating it does no harm.

```typescript
import { Pool } from 'pg'
import { PostgresSessionStore } from './PostgresSessionStore.js'

const pool = new Pool({ connectionString: process.env.DATABASE_URL })
const store = new PostgresSessionStore({ pool })
await store.ensureSchema()
```

With any of these three values of `store`, continuing an earlier session uses the same call. The options carry the store in `sessionStore` and the earlier session's ID in `resume`:

```typescript
import { query } from '@anthropic-ai/claude-agent-sdk'

for await (const message of query({
  prompt: 'Continue where we left off',
  options: {
    sessionStore: store,
    resume: 'previous-session-id',
  },
})) {
  // ...
}
```

The team therefore writes the resume loop once and changes only the lines that build the store.